**Q: Claude Code says its page fetch was blocked, but I never got a chance to approve it. How do I let it through?**

This can happen in auto mode, the default for terminal and VS Code sessions of Claude Code. There, a classifier reviews WebFetch calls (Claude's web page lookups) instead of prompting you, and it can block them. The fix is an allow rule for the domain in a settings file:

```json
{
  "permissions": {
    "allow": ["WebFetch(domain:example.com)"]
  }
}
```

If the classifier was what blocked the fetch, you have a second option. Open `/permissions` in the terminal, go to the **Recently blocked** tab, and approve the fetch there so that Claude can retry it.